Apps that route a Claude sign-in through WorkOS may find the ID token rejected because WorkOS expects RS256 while Anthropic signed with ES256. Sign in with Claude is in beta, and ES256 is its default algorithm. The fix happens in WorkOS: open the OIDC connection, go to its **Advanced settings**, and set the WorkOS **ID token signing algorithm** to ES256.